Fast mode is an opt-in feature that Claude Fable 5.2 supports in Messages API requests. A request carrying this setting can run in fast mode and is then charged at fast mode prices:

```text
speed: "fast"
```

Requests without it need no change, and removing `speed` is how to decline fast mode. Claude Opus 4.8 doesn't offer fast mode and returns an error for `speed: "fast"`. Any request still routed to Claude Opus 4.8, a retry for instance, has to leave `speed` out.